Creating, editing and enriching assets from an AI assistant is not limited to one kind of asset in the Collibra plugin, whose Claude marketplace page says "assets of any type." Collibra's MCP server has two tools named for creation, `prepare_create_asset` and `create_asset`, and one named for editing, `edit_asset`. It also offers `get_asset_details` and `list_asset_types`.